Luis pulls a colleague's branch, opens it in VS Code, and sees red squiggles in files he has never touched. His habit has been to copy each message out of the Problems panel and paste it into the chat with Claude, since Claude had not edited anything yet.

Copying is unnecessary with the Claude Code extension for VS Code. The 2.1.285 release on September 29, 2026 added an on-demand diagnostics tool. It lets Claude in the panel read the errors and warnings currently listed in the Problems panel at any time, not only right after Claude edits a file.

Luis can open the Claude panel and write, "Look at the current errors and warnings in my Problems panel and explain them." Claude can read the list as it stands at that moment, even though no edit came first.